`message_delta`, in its final occurrence on a Claude API stream, carries the `fallback_message` entry that identifies the model that took over after a partway refusal. This applies to server-side fallback, the beta that retries refusals on another model. The same name is available from `to.model` on the last `fallback` block. By contrast, `message_start` names the requested model in this situation, and since `usage.service_tier`, `usage.inference_geo` and `usage.speed` come from `message_start`, they describe the attempt that opened the stream.